**Worked example: following three requests through an organization that uses EFS**

Suppose an organization on Claude Platform has two workspaces. Enterprise Frontier Safeguards (EFS), the beta Zero Data Retention offering for eligible organizations that use Claude's most capable models, is in effect for `research`. The `support` workspace uses Anthropic-managed storage and is not on EFS.

| Messages API request | Developer API key sent | Model | EFS applies? |
|---|---|---|---|
| A | Key for `research` | Claude Fable 5.2 | Yes |
| B | Key for `research` | A model with no data retention requirement | Yes |
| C | Key for `support` | Claude Fable 5.2 | No |

The deciding column is the key. Claude Platform picks the workspace from the Developer API key or workspace ID that accompanies the request. Request B shows that the model makes no difference: after EFS takes effect for a workspace, all requests to all models there are included. Request C names the same model as A but uses a workspace outside EFS.

For A and B, Sealed Safety Data goes to customer-owned storage, a bucket in the organization's own cloud account. That data consists of prompts, responses, and model reasoning, encrypted in Anthropic's format, and the organization's team can't read it even though the bucket is theirs. For C, Anthropic stores encrypted copies of the prompt and response.

Now suppose that automated safety monitoring, which Anthropic runs, flags activity in `research`. Anthropic Human Review is always off under EFS, so Anthropic sends a Safety Case to the organization. The organization's own team receives it, investigates, and responds.

Protected health information must stay out of `research`, because EFS is not a HIPAA-eligible service and isn't covered by a Business Associate Agreement.